State detection is the first check in the science reference of the `k12-lesson-plan-creation` skill, part of Anthropic's anthropics/k12-teacher-skills repository. Claude is told to scan the conversation for a state name, for state-specific codes such as TEKS, SOL, OAS or CA-NGSS, or for a statement like "I teach in [state]." If a state is found, Claude stores it, passes it as the jurisdiction in the Learning Commons Knowledge Graph standard lookup, and updates the default standard framework to match.